Requests and responses need different edits once the one-value enums disappear in v2 of the Claude API Go SDK (API version `2026-10-21`). On the reading side, test the field against its string. On the writing side, omit the required one-value `Type`, because marshaling supplies its only value, as the beta struct `BetaManagedAgentsTextBlockParam` shows:

```go
// Response
switch event.Type {
case "agent.message":
}

// Request
anthropic.BetaManagedAgentsTextBlockParam{Text: "Hello Claude!"}
```